A newcomer who runs a small business and wonders where to begin with Claude has three suggested entry points on Claude Academy. For collaboration skills there is "AI Fluency for small businesses". For setting up the plugin there is "How to install and use the Claude for Small Business plugin", and for seeing workflows in action there is "Using Claude for your small business". All three are the recommended starting resources of the collection called "Claude for small business".